**Got an `elicitationId` back from mcpdo. What are my reply options?**

There are four, and which ones apply depends on whether the MCP server asked in form mode (fields to fill in) or URL mode (a link to visit):

```bash
mcpdo elicitation/respond <elicitationId> approved:=true   # form fields as key:=value or JSON
mcpdo elicitation/respond <elicitationId> --done           # URL mode: I finished
mcpdo elicitation/respond <elicitationId> --decline        # form mode only
mcpdo elicitation/respond <elicitationId> --cancel         # either mode
```

Form answers go in as `key:=value` pairs or JSON. `--decline` is available only for forms, so to back out of a URL request use `--cancel`. The experimental `mcpdo` client never auto-accepts a URL-mode elicitation, so send `--done` yourself once the step at that URL is finished.